Stacks built from more than one Compose file need that full list of files declared in the terminal before a self-hosted Claude Managed Agents database restore. Include the base `docker-compose.yml`, any `docker-compose.override.yml`, and each extra file, as this example does for two files:

```bash
export COMPOSE_FILE=docker-compose.yml:docker-compose.egress.yml
```

The list goes in `COMPOSE_FILE`. If the stack also runs under a custom project name, export that name as `COMPOSE_PROJECT_NAME`.